Sandboxing the sessions that a Claude Code Remote Control server starts is done by enabling sandboxing in a settings file, not through a command-line flag. Remote Control is the feature that connects claude.ai/code and the Claude mobile app to sessions on your machine. If `claude remote-control` quits with an error on v2.1.300 or later, check whether your command still includes `--sandbox` or `--no-sandbox`, since that version removed both and the server refuses to start with them.